**My console is full of "Update:" lines with nothing after them. What did I get wrong in my Python loop?**

The loop is probably printing empty thinking blocks. With the Claude Messages API's beta setting `thinking.display: "updates"` (beta `thinking-display-updates-2026-08-18`), a model such as `claude-fable-5-2` leaves reasoning blocks empty, and only progress updates, its short notes between tool calls, have text. Put a guard on the `"thinking"` case so that it matches only when `block.thinking` has text. In the Anthropic Python SDK, with `response` returned by `client.beta.messages.create`:

```python
for block in response.content:
    match block.type:
        case "thinking" if block.thinking:
            print(f"Update: {block.thinking}")
        case "tool_use":
            print(f"Tool call: {block.name}")
        case "text":
            print(block.text)
```

The `"text"` case prints Claude's answer, along with any short remark that it writes as text in place of an update.